Priya maintains the startup script that her company requires for every process on its workstations. The script supports several profiles, and she has been keeping a separate copy of it just for Claude Code, with the profile name hard-coded.

One script is enough, because Claude Code lets a corporate launcher take arguments of its own. She writes them after the launcher's absolute path in the `CLAUDE_CODE_PROCESS_WRAPPER` environment variable or the equivalent `processWrapper` setting:

```
/opt/corp/launcher --profile cc
```

Her script must then remove `--profile` and `cc` before its closing `exec "$@"`, so that only the Claude Code command remains, unchanged. Claude Code parses the value as an argument list, with no variable expansion or globbing.

The variable requires Claude Code v2.1.208 or later, and the setting requires v2.1.210 or later. On Windows the variable is ignored and processes start unwrapped.